**Do I need Opus for structured outputs?**

*I saw an invoice extraction example that used `claude-opus-5-6`, so I figured JSON schema output is Opus-only. Can I do it on Sonnet or Haiku?*

Yes, models in both families support it. Structured outputs make Claude's response follow a JSON schema sent with the request, and the feature extends beyond Opus.

Four Sonnet models are supported:

- `claude-sonnet-5-6`
- `claude-sonnet-5-5`
- `claude-sonnet-5`
- `claude-sonnet-4-6`

Two Haiku models are supported:

- `claude-haiku-5-5`
- `claude-haiku-4-5-20251001`

With the Python SDK, set `model` in `client.messages.parse(...)` to one of these six IDs, pass your Pydantic class as `output_format`, and read the result from `response.parsed_output`.